**Q: I've been passing `claude-opus-5-5` to the Claude API for a while, and a colleague keeps talking about "aliases" and "pinned snapshots." I nod along, but honestly I don't know how Claude's model names are organized. Where is that explained?**

Read "Model IDs and versioning" in the Claude Platform documentation. That page explains how Claude model IDs, aliases, and pinned snapshots work, so it addresses both terms your colleague uses:

https://platform.claude.com/docs/en/about-claude/models/model-ids-and-versions

A model ID is the string that identifies a model, and it can vary by platform. Claude Opus 5.5 is `claude-opus-5-5` on the Claude API, `anthropic.claude-opus-5-5` on Amazon Bedrock, and `global.anthropic.claude-opus-5-5` on Amazon Bedrock (bedrock-runtime). For the rules behind aliases and snapshots, go to the versioning page.